In the output template of `/research-synthesis`, a skill in Anthropic's Design plugin (repository anthropics/knowledge-work-plugins), the Recommendations section ranks items by priority, and each item carries a reason:

```markdown
### Recommendations
1. **[High priority]** — [Why, based on which findings]
2. **[Medium priority]** — [Why]
3. **[Lower priority]** — [Why]
```

After it come Questions for Further Research, which lists what is still unknown, and Methodology Notes, which covers how the research was conducted and any limitations or biases to note.